**Usage numbers and AI Fluency: a comparison**

Anthropic's webinar "Measuring AI Fluency at Your Organization" rests on a contrast between two ways of answering one question. After a company rolls out AI, its leadership asks whether the rollout is working. One answer draws on usage numbers. The other measures AI Fluency, which in the webinar's framing has to do with whether people are actually getting good at using AI.

| | Usage numbers | AI Fluency measurement |
|---|---|---|
| What is examined | Seat counts and logins | Mindsets, access, and task success |
| Anthropic's position | They do not show whether people are actually getting good at using AI | The three parts form "a simple framework" for measuring AI Fluency |

Anthropic's claim about the left-hand column is worded with a condition: usage numbers *alone* do not capture AI Fluency. The webinar was accordingly billed as showing what to look at beyond usage.

The right-hand column is where the listed topics of the webinar continue. The first learning item paired an explanation of what AI Fluency is with the reason usage figures fall short of it. After the three-part framework of mindsets, access, and task success, attendees were to learn lightweight ways to start collecting these measurements in their own environment. The final listed item was how an organization turns what it finds into an enablement plan.